Two requests fail against the beta IP allowlist endpoints of the Claude Admin API as long as the organization's allowlist is on. One comes from an address outside the list. Move to a listed address, or retry later if its range was added moments ago; the response is 403 `ip_not_in_allowed_range`. The other submits a list with no ranges at all. Leave at least one range in, or switch the allowlist off in settings beforehand; the response is 400 `ip_allowlist_cannot_remove_last_range`.